Credentials, specialty, license state and active status are the four things that Anthropic's prior-auth skill (GitHub repository anthropics/healthcare) checks about the provider behind a prior authorization request. The check relies on the provider's 10-digit NPI and on two tools, `npi_lookup_provider(npi="...")` and `npi_verify_credentials(...)`. Both tools belong to the NPI MCP Connector, one of the connectors that the skill's Intake & Assessment subskill requires.